**Q: I haven't set up anything about my writing style. Will the proposal-builder skill just have Claude make up a friendly persona for my business?**

No, the skill rules that out. In Anthropic's Small Business plugin, the proposal-builder skill tells Claude to match a proposal's tone to the owner's shared voice profile, because the customer has usually already exchanged mail with the owner and a proposal that reads nothing like those emails is jarring. If no profile exists yet, Claude is to ask for three emails the owner was happy with. Should the owner decline, the skill has Claude write plain and neutral and say that the proposal is un-voiced. Its instruction is explicit: "Never invent a personality."